Jonas forwards each user question straight to Claude and is puzzled about when the model is supposed to learn that GitHub tools exist on a separate program. The order of steps is the issue. In an application that uses the Model Context Protocol (MCP) with Claude, tool discovery comes before the request to Claude. After the user submits a query, Jonas's server needs to know which tools it can send along. It asks the MCP client, its bridge to the tool provider, for the available tools. The client sends a ListToolsRequest to the MCP server, the program providing the tools, and receives a ListToolsResult with the list. Only then does his server send Claude the user's query plus the available tools. With both in hand, Claude can decide whether a tool call is needed.